Plugins in the Claude apps are packages that contain several skills together with connectors, commands, and agents, so that you add them as one unit. A skill on its own is a task-specific procedure that Claude loads when a request matches. Skills that come inside a plugin turn on and off with the plugin, are managed from the plugin's page, and can't be removed individually while the plugin is installed.